**Scoping a `self_hosted` environment for Claude Managed Agents. I budgeted two sprints for a custom worker since I believe nothing ships for this. Correct?**

Prebuilt workers do exist, so revisit that estimate. Claude Managed Agents (beta) offers self-hosted workers that drive an environment of type `self_hosted`. When you evaluate them, there are four things to look at: their `ant beta:worker` CLI flags, their environment variables, their filesystem paths and their SDK helper options.

One duty is specific to this environment type. In sessions with a `self_hosted` environment, your integration is responsible for providing `agent_toolset` results through `user.tool_result` events. The SDK helpers and the CLI do this automatically.